The `skills/triage/references` directory in Anthropic's On-Call Kit (anthropics/oncall-kit) holds worked-example triage reference files arranged to show a growth gradient, meaning how such a file fills out as incidents accumulate. `test-failures.md` and its sibling files represent the medium shape that a reference has a few weeks in. `deploy-rollout.md` represents a later stage, showing what a quarter of accreted incidents looks like.